A contracts manager at a logistics company has a supplier's services agreement back from review, and three people want the result. The lawyer wants every issue in detail, a colleague in a chat channel wants a quick answer, and the negotiator wants marked-up text.

The vendor-agreement-review skill in the commercial-legal plugin of Anthropic's claude-for-legal repository defines three output formats that fit these readers. The skill reviews an inbound vendor agreement against the team's playbook, meaning its recorded contract positions. The full review memo is the default. The Slack-sized summary is two lines and a link, for when someone asks "is this okay?" in a channel. The redline document, a .docx with tracked changes, is produced only if the user asks for it, so the contracts manager has to request it. The plugin treats every output as a draft for attorney review.